**Does `break` shut down a tool runner?**

*I break out of my `for message in runner:` loop (Anthropic Python SDK, `client.beta.messages.tool_runner()`) and figure that's the end of it. Anything else to clean up?*

Leaving the loop early does not end the runner. What you do next depends on whether you want to continue.

To continue, call `runner.until_done()`, which resumes the runner and returns the final message. To stop a runner that you will not resume, call `runner.close()`, which also ends the runner's OpenTelemetry span. On the async runner, the call is awaited: `await runner.close()`.

```python
for message in runner:
    break

# Either resume and get the final message:
final = runner.until_done()

# Or, if you won't resume, stop the runner instead:
# runner.close()
```